**`mcpAuthMetadataRouter` (MCP TypeScript SDK)**

`mcpAuthMetadataRouter`, exported by `@modelcontextprotocol/express` in the Model Context Protocol (MCP) TypeScript SDK, serves a server's Protected Resource Metadata (PRM) document, which tells clients about its authorization servers and supported scopes. For a server at `http://localhost:3000/mcp`, the document appears at `/.well-known/oauth-protected-resource/mcp`. The router also mirrors the authorization server metadata, for older clients that look for it on the MCP server. The authorization example for protocol version 2026-07-28 mounts it this way:

```typescript
app.use(
  mcpAuthMetadataRouter({
    oauthMetadata,
    resourceServerUrl: MCP_SERVER_URL,
    scopesSupported: ["mcp:tools"],
  }),
);
```